**The Sales command-center page**

The Sales command-center page is the closing step of Chain 1, the gated quoting sequence described in the `quote-build` skill of Anthropic's Claude for Manufacturing plugin. It shows commercial performance for the period and carries the intake record and the quote by reference. It is produced as an artifact that the user places, and nothing is written to a system. The customer-facing version has no margin line. The skill refers Claude to `shared/command-center.md` for the page.